**Why nothing changed in price on September 1, 2026**

September 1, 2026, had been set as the day one Claude model would climb from $2 / $10 to $3 / $15 USD per million tokens (MTok). Anthropic called that increase off on August 10, 2026, and declared the lower, formerly introductory figures to be the standard price. A spreadsheet still carrying the higher numbers overstates the cost of the model concerned, Claude Sonnet 5.